A one-off run sometimes needs a different system prompt or a different tool list than the stored agent has. The Claude Managed Agents beta handles this without any edit to the agent, the reusable configuration that sessions reference by ID. The changed values are supplied for a single session as overrides. The fields that accept them are `system`, `tools`, `skills`, `mcp_servers` and `model`. Swapping `model` this way drops the agent's `effort` unless the override's `model` object sets it.